Telling a Claude model how much time has passed lets it adjust its pace, but no mechanism holds it to that number. Ending the task from application code works the other way around: the cutoff is enforced, yet the model never sees it. In latency work on the Claude API, the visible, unenforced count is called a signal. The invisible limit, imposed by the code or by the API itself, is called a stop.